Where a OneNote notebook lives determines which scope Claude Desktop's local Microsoft 365 connector needs to read it. For a notebook in the user's own OneDrive, listing its sections and pages and reading a page call for `Notes.Read`. For one that belongs to a team, a SharePoint site, or another user, and that the signed-in user can open, the scope is `Notes.Read.All`. Neither is requested by default. Before adding them, grant admin consent in Microsoft Entra and confirm that all devices run Claude Desktop 19.9903.0 or later.